After removing all stray text from its tool-result messages, a gardening advice app still gets an occasional reply with no content. The developer considers looping on the same conversation until something comes back.

Sending an empty `end_turn` response back unchanged won't help on the Claude Messages API, because Claude already determined that it is done. With the message structure already fixed, the last resort is a continuation prompt: a short instruction in a new user message. In Python:

```python
response = client.messages.create(
    model="claude-opus-5-6", max_tokens=1024, messages=messages
)

if response.stop_reason == "end_turn" and not response.content:
    messages.append({"role": "user", "content": "Please continue"})
    response = client.messages.create(
        model="claude-opus-5-6", max_tokens=1024, messages=messages
    )
```

One case is excluded. If the app uses async tools and a tool call, such as one answered with `status: "running"`, is still running, it should not send this prompt; async tools have their own handling for empty responses.